**Integration notes: one `access_type` field, four spellings**

A vendor on the Claude API whose end customers apply to Anthropic for zero data retention (ZDR) represents each of those customers with its own user profile. The profile's access type has to be `application`. That value is the default, so leaving the field unset gives the right result. Teams that review code in several languages should recognize each name for the field:

| Where | Name |
|---|---|
| API field | `access_type` |
| Java and PHP SDKs | `accessType` |
| C# and Go SDKs | `AccessType` |
| CLI | `--access-type` |

Creating the profile is half of the work. The vendor also attributes every request for that end customer with the user profile's ID.

**Which organization creates profiles.** Profiles and enrollment links (the links from which end customers apply) come from an organization that meets three conditions. It is on the Claude API, it is set to **Customer use** in the Verification Portal, and it doesn't have HIPAA readiness. Usually this is the organization that already serves end customers. A vendor that has no organization fitting the description asks its account team.

**How a setup gap shows up.** Creating an enrollment link can return a `404`. Confirm the user profile ID first. If the ID is right, check two things: that the Platform Zero Data Retention terms were accepted, and that the organization is set to **Customer use**. Access can take a few minutes, so a failure right after either change may clear on retry. An error that continues goes to the account team.